Counting zeros is how Mei, who maintains build configuration for a data team, once typed a hundred thousand where she meant a million. She would like to write large numbers in her Claude Code environment settings in a form that a reviewer can check at a glance.

Claude Code 2.1.211 updated its integer environment variables, such as those for timeouts, token budgets and retry counts, to accept two more spellings:

- scientific notation, such as `1e6` for one million
- digit separators, such as `64_000` for sixty-four thousand

Mei can now write `1e6` in place of `1000000` and `64_000` in place of `64000`. Since the change arrived in 2.1.211, she confirms that her teammates run that version or later before she commits the new spellings to shared configuration.